A code-review bot trims an old message from its conversation to save space, and its next call to the Claude API comes back with a 400 error. The developer rules out anything related to thinking, since the bot never requested it.

That conclusion is unsafe. The bot uses the tool runner, the beta SDK helper that loops through Claude's tool calls, and on models with preserved thinking, content already sent should be left alone. An edit to the system prompt, to the tools or to an earlier message invalidates the thinking blocks that come after the edited part. The following request can then be rejected with a 400, and this holds even when the application didn't ask for thinking.

For the bot's actual goal of a shorter history, the runner offers compaction, either at a token threshold or on demand. A tool result can also be edited, depending on the SDK, before it is first sent.